Lena, who builds travel-booking automations, saved the identifier of a "Continue" button on the first page and reused it after the next page loaded. She wants to know why that is unreliable. In the browser toolset of Anthropic's beta Messages API, such an identifier belongs to a `BetaBrowserRefTarget`, which points to a page element by a reference from a prior `read_page` or `find` result:

```json
{ "type": "ref", "ref": "ref_7" }
```

References have two limits. They are scoped to the tab that produced them, so one taken from a flights tab does not apply in a hotels tab. They also become stale after navigation or a major re-render, which is what happened to Lena's button. On the new page, another `read_page` or `find` supplies a current reference.